## Memories as files: the agent's view inside a self-hosted sandbox

An agent in a self-hosted Claude Managed Agents session works with a memory store as a directory of files. The `EnvironmentWorker` from the Python, TypeScript or Go SDK arranges this; the `ant` CLI worker and the C#, Java, PHP, Ruby and Rust SDKs do not mount stores.

A store is attached at session creation, up to 8 per session:

```python
resources=[{"type": "memory_store", "memory_store_id": ..., "access": "read_only"}]
```

After downloading a store under `/mnt/memory/`, the worker puts its directory in the file tools' `allowed_roots`. A store attached with `access: "read_only"` also goes into `read_only_roots`. From then on the agent uses its everyday `read`, `write`, `edit`, `glob` and `grep` tools on memories, and those calls appear in the event stream like any other tool event.

A `write` changes the working copy on your disk first. Following tool calls, the worker reconciles that copy with Anthropic's side, at most once per sync interval (15 s by default). Files the agent modified are sent up, and changes made remotely are written down to disk.

One file in every store directory is not a memory: `.anthropic-memory-store` is a marker the worker checks. Leave it untouched, since a directory whose marker has been deleted or altered will not be synced.

The local directory never becomes the authoritative record. Anthropic's copy of the store remains the source of truth, so memory versions, redaction, and viewing or editing in the Console work just as they do for cloud sessions.